**I'm wiring a Claude Managed Agents session into a CI pipeline with `permission_policy` set to `auto`. What should the pipeline reply if a tool call stops and asks?**

Reply `deny`. In Claude Managed Agents (beta `managed-agents-2026-04-01`), this setting on the `agent_toolset_20260401` entry does not remove approvals:

```json
"default_config": { "permission_policy": { "type": "auto" } }
```

Under `auto`, a tool call can pause and wait for you to approve it. A CI pipeline that no person is watching is an unattended run, and the answer to a paused call in an unattended run is `deny`. Do not write a handler that answers `allow` to every paused call. That warning is not limited to unattended runs: blanket approval should never be used.